A tutoring app built on Claude has thousands of subscribers, and its founder, Tomás, has one recurring worry. If a single subscriber misuses the app, he fears the consequences could land on the company's entire organization and cut off everyone else.

User profiles address that risk. A user profile is an opaque identifier that a platform assigns to each end customer and sends with every request made for that customer. With those IDs in place, Anthropic can tell one customer's traffic from another's. When misuse happens, a restriction or ban can then apply to the one user profile involved instead of the whole organization. For Tomás, this means creating a profile for each subscriber, storing the ID that Anthropic returns, and attaching it to each of that subscriber's requests.